A cleanup job that deletes Claude Managed Agents (beta) environments over raw HTTP should check for status 204, because that is what the delete call returns. The job sends `DELETE /v1/environments/{environment_id}` along with an API key, an `anthropic-version` header and `anthropic-beta: managed-agents-2026-04-01`. The operation's name is DeleteEnvironment, and the equivalent Python and TypeScript SDK method is `client.beta.environments.delete`.